Just-in-time provisioning is how Claude Platform on AWS creates Claude Console users: the platform provisions yours the first time you sign in through the AWS Console. A session opened that way is scoped to your Claude Platform on AWS organization. The Claude Console signals this with an **Account managed by AWS** indicator in the bottom-left of its sidebar. Claude Platform on AWS is the Anthropic-operated Claude API accessed through an AWS account.